EFS, short for Enterprise Frontier Safeguards, is a beta Zero Data Retention offering for eligible organizations on Claude's most capable models, and it excludes one category of data outright: protected health information (PHI). Two facts lie behind the exclusion. EFS isn't a HIPAA-eligible service, and a customer's Business Associate Agreement (BAA) doesn't extend to it. Do not send PHI to any workspace that has EFS turned on.